**Q: Web fetch or browser use? I need Claude to click through a tabbed product page and type into its search box.**

Pick the browser use tool. Clicking, filling forms and JavaScript rendering need a real browser, and the Claude API's web fetch tool currently does not support websites rendered dynamically with JavaScript.

The two tools also split the work differently. Browser use is a client tool: your application drives the browser and sends page text or screenshots back to Claude as tool results. Web fetch is a server tool, so Anthropic's API retrieves the content during the request and your code runs nothing. Web fetch fits reading the full content of a specified webpage or PDF, and browser use fits pages that have to be rendered or interacted with.